**Quick check on my agent JSON for Claude Managed Agents: `{"type": "custom", "skill_id": "skill_abc123", "version": 1}`. Anything off?**

One thing: the version is written as a string, so use `"1"` with quotes. The rest is correct. Every entry in an agent's `skills` array in Managed Agents (beta, header `managed-agents-2026-04-01`) names a `type` and a `skill_id`. The type is `custom` for your own skill and `anthropic` for one from Anthropic, such as `xlsx`:

```json
"skills": [
  { "type": "custom", "skill_id": "skill_abc123", "version": "1" },
  { "type": "anthropic", "skill_id": "xlsx" }
]
```

The `skills` array is a top-level field of the CreateAgent body and takes up to 500 entries.